A support-center analyst at a furniture retailer has questions that go beyond a simple comparison of two averages. He wants to compare average handling time across four regional teams, compare two shifts on a one-to-five satisfaction rating, and check whether complaint type is linked to sales channel. The statistical-analysis skill in Anthropic's Data Analyst plugin lists a test for each situation. ANOVA compares the means of three or more groups, such as multiple segments or variants, so it suits the four teams. The Mann-Whitney U test compares two groups when the data is non-normal, as with skewed metrics or ordinal data (ranked values like the rating scale), so it suits the two shifts. The chi-squared test looks for an association between two categorical variables, which describes complaint type and sales channel.